Suppose a connected platform returns a health flag on a fund through a further read, such as concentration and flagged issues, instead of through its fund-health read. Claude is told to keep that flag out of the further read's own write-up and put it wherever the skill being run puts flags from the fund-health read. The governing line, "It goes where the skill puts it, whichever read returned it," is one of the fund-health rules in Anthropic's Claude for Financial Advisors plugin.